`Machine classes` is a table that the `quote-build` skill of Anthropic's Claude for Manufacturing plugin reads from under `### Machining data` in the `## Plant context` block. Its columns are Machine class, Work centers, Cell, Setup hours, Tool change min and Basis. When the table is absent, setup at rung 3 (the geometry-derived rung of the hours ladder) cannot be taken from the plant. The skill names the gap, and then either the estimator supplies the setup or the operation falls to rung 4, first principles.